**An empty comment has two possible causes**

Text that a person saved while attesting to a security control can run to 2,000 characters, yet the Claude Compliance API Security posture endpoint may return `null` in its place. Either nothing was saved, or the response's top-level `comments_status` has a value other than `available`, such as `not_enabled`. Check `comments_status` before concluding that the attester wrote nothing. The text lives in `comment`, one of four fields of the control's `attestation` object. Its siblings are `attested_at` (the creation time, RFC 3339 in UTC), `attested_by` (the person) and `state` (whether the attestation is in effect).